The renewal-tracker skill in Anthropic's claude-for-legal commercial-legal plugin uses a contract's governing law to decide which holidays move a cancel-by date back. For the US that means federal holidays, plus the state's holidays if governing law is a state. England & Wales uses bank holidays, Canada federal plus provincial holidays, and Singapore public holidays. Germany uses Feiertage, which vary by Bundesland, so Claude is told to ask which. If a non-US calendar can't be determined, Claude flags that US federal holidays are a placeholder to be verified.